**Where do files physically end up if I point the Compose stack at `/srv/files`?**

They go into the stack's `files` volume. A Docker Compose stack for self-hosted Claude Managed Agents uses that volume as its file store, the place that holds file contents for the Files API (in preview), when `compose.config.yaml` contains this setting:

```yaml
files:
  store: {backend: directory, directory: {path: /srv/files}}
```

Be careful with teardown: `docker compose down -v` deletes the `files` volume and every file in it. A database backup doesn't include those contents, so back up the store yourself. The directory backend is meant only for servers on one host.